**Our tool definitions never change, our context refreshes daily, and the chat grows every turn. Will Claude API automatic caching handle all three layers?**

Not by itself. The top-level `cache_control` field that enables automatic caching places exactly one breakpoint (the point up to which the prompt prefix is cached), and it goes on the last cacheable block. Your prompt has several stability boundaries, places where slower-changing content gives way to faster-changing content, and covering them takes explicit `cache_control` markers.

Caching is a prefix match and the prompt renders as `tools`, then `system`, then `messages`, so keep stable material first and mark each boundary. A request has 4 breakpoint slots, and an automatic breakpoint uses one if you keep it for the conversation tail.